# Worked example: a Claude Team plan adopts OneLogin SSO

Priya administers a company's Claude Team plan and wants colleagues to use single sign-on (SSO) with OneLogin as the identity provider.

She first checks that she qualifies. She holds the Owner role in Claude, which is enough, because Team and Enterprise plans require Owner or Primary Owner (a Console organization would require Admin). She also has OneLogin Super User access, and the company's domain is already verified in the Claude organization's settings.

In the OneLogin Admin portal she follows Applications → Applications → Add App and types "SAML Custom Connector" in the search. She picks "SAML Custom Connector (Advanced)", calls it "Claude", and clicks "Save".

After completing the SAML settings, Priya opens the Parameters tab to map attributes and adds one field:

| Field name | Value |
|---|---|
| `email` | `Email` |

The value refers to OneLogin's Email field for each person. On an Enterprise plan or an eligible Console organization, SCIM provisioning would have to use that same field. Team plans have no SCIM provisioning, so Priya skips that step and uses JIT (just-in-time) provisioning.

Next comes access. In the Users tab she assigns one colleague, Tomas, individually as a tester. For everyone else she plans to use Rules, which assign people automatically by role or group.

Tomas completes an SSO login, and Priya confirms that he lands in the organization's workspace. Had SCIM been enabled, she would also have read the OneLogin provisioning activity log to confirm that people were created in Claude.